**Finding out who is in a Zoom Video SDK web session and what their media is doing**

An app that wants to know whether a participant has video enabled reads the boolean `bVideoOn`, and for whether audio is muted it reads the boolean `muted`. The `audio` field takes the value `'computer'`, `'phone'` or an empty string `''`. Identity comes from `userId`, which is unique, and from `displayName`, the name shown for the user. All five properties sit on each participant object that the Zoom Video SDK for Web hands back from `client.getAllUser()`.